To find out whether an optional value really came back from the Claude API, the author of a Go pet-adoption matcher decodes every response a second time into a generic map and looks for the key. That second pass is unnecessary.

Response structs in the Anthropic Go SDK carry a `JSON` field with metadata for each property, and that metadata has a `.Valid()` method. It reports true only if three things hold: the property was present, it was not `null`, and it unmarshaled successfully. Otherwise it reports false and the regular field contains its zero value. With an illustrative `Animal` struct that has `Name`, `Owners` and `Age` fields:

```go
raw := `{"owners": 1, "name": null}`
var res Animal
json.Unmarshal([]byte(raw), &res)

res.JSON.Owners.Valid() // true
res.JSON.Name.Valid()   // false, res.Name is ""
res.JSON.Age.Valid()    // false, res.Age is 0
```